An operations director at a mid-sized manufacturer had read about AI agents that chase supplier confirmations and check purchase orders for grocers. She wanted to know whether the company behind them served factories like hers, or only shops.

Anthropic's customer case study on Duvo gives the startup's stated direction. Duvo, which builds Claude-based AI agents for enterprise operations, said it was doubling down on retail and CPG (consumer packaged goods). Manufacturing and logistics were named as the industries coming next.

For the director, this meant that manufacturing was on Duvo's list but was described as the next step. The work Duvo reported at the time was procurement, supply chain, and category management for multi-billion-euro retail and CPG companies, with Rohlik Group, an online grocer, as its detailed example.